If the documented commands for the MCP tunnel stack in Claude Enterprise can't locate the Deployment, Secret or Job of a Helm install, check what their names begin with. A prefix of `<release-name>-mcp-tunnel` appears when the release was named without `mcp-tunnel` in it. Choosing a release name that contains `mcp-tunnel`, for example `mcp-tunnel-3`, avoids that prefix and the failed lookups it causes.